**What changes on paper between Claude Opus 5.6 and Claude Sonnet 5.6?**

*Opus 5.6 to Sonnet 5.6: which specs do I give up?*

Among the headline specifications, only price and latency differ, and both favor Claude Sonnet 5.6. Its base price is $2 per million input tokens and $10 per million output tokens, half of the $4 and $20 for Claude Opus 5.6. A workload of 10 million input and 2 million output tokens comes to $40 on Sonnet 5.6 and $80 on Opus 5.6. Comparative latency is Fast for Sonnet 5.6 and Moderate for Opus 5.6.

Both models have a 1M-token context window, a 128K-token max output, adaptive thinking that is always on, a default effort of `medium` on the Claude API, and a reliable knowledge cutoff of October 2026.